**We message our long-running Managed Agents session every few days to keep its files alive. That resets the 30-day timer, right?**

It doesn't. In Claude Managed Agents (beta), the 30 days are counted from the sandbox's creation, and using the session doesn't push the deadline back. When the window closes, the sandbox state, including files and installed tools, can't be recovered. You can still resume the session, but the agent works in a fresh sandbox.

If your workflow relies on what the sandbox contains, tell the agent to write the important artifacts to outputs before the 30 days are up.